After six rewrites of the instruction "quote the line that best proves your answer," a developer on a debate-prep tool still isn't satisfied. The quotes that come back from position papers are on topic, yet coaches often find a stronger sentence nearby.

A seventh rewrite is not the only option. The citations feature of the Claude API returns the passages that support each claim, and in Anthropic's evaluations it is significantly more likely to cite the most relevant quotes from documents than purely prompt-based approaches. All active Claude models support it, `claude-opus-5-6` among them.

To try it, the developer takes the position papers out of the prompt string, sends each as a `document` block with `citations.enabled=true`, and asks the question in a text block. The quotes arrive in each citation's `cited_text`. The result comes from Anthropic's evaluations, so a comparison on the tool's own papers is worthwhile.